Hiding a passcode in the Zoom Meeting SDK's web interface is a display change and does not alter the underlying security settings of the meeting. The same holds for the other meeting info fields: topic, MN and invite. In Component View, the npm-based view, the setting that picks which of these fields the SDK UI shows is `customize.meetingInfo`, as explained in the Component View UI customization reference of the partner-built Zoom plugin for Claude in anthropics/knowledge-work-plugins.